# Decision Guide: Which `toolrunner` Constructor Fits Your Go Tool?

In the Anthropic Go SDK, a `BetaTool` (a beta type) holds a tool's definition together with the handler that executes it. The `toolrunner` package builds one in three ways, and the choice depends on where the input schema comes from. Whichever you pick, leave the generic type parameter out, because it is inferred from your handler's signature.

**Your input is a Go struct.** Choose `NewBetaToolFromJSONSchema(name, description, handler)`, the recommended route. The schema is generated from the struct's `jsonschema` tags, and the call returns the tool and an error.

```go
City  string `json:"city" jsonschema:"required,description=The city name"`
Units string `json:"units,omitempty" jsonschema:"enum=celsius,enum=fahrenheit,description=Temperature units"`
```

**Your schema is already written as JSON.** Choose `NewBetaToolFromBytes(name, description, schemaBytes, handler)`. It also returns a tool and an error. The third argument looks like this:

```go
[]byte(`{"type": "object", "properties": {"city": {"type": "string", "description": "The city name"}}, "required": ["city"]}`)
```

**You want full control over the schema.** Choose `NewBetaTool(name, description, schema, handler)` and pass an `anthropic.BetaToolInputSchemaParam` directly. This constructor differs from the other two in returning the tool alone, with no error value.

```go
anthropic.BetaToolInputSchemaParam{
	Properties: map[string]any{
		"city": map[string]any{"type": "string", "description": "The city name"},
	},
}
```

**You prefer to parse the input yourself.** This is a choice about the handler and needs no fourth constructor. Declare the handler's input as `json.RawMessage` or `[]byte`, for example in a handler passed to `NewBetaToolFromBytes`, and call `json.Unmarshal(input, &data)` inside it.

| Constructor | Schema source | Returns |
|---|---|---|
| `NewBetaToolFromJSONSchema` | Struct tags | Tool, error |
| `NewBetaToolFromBytes` | JSON bytes | Tool, error |
| `NewBetaTool` | `BetaToolInputSchemaParam` | Tool |